**Connected services in the Claude Science desktop app**

The Claude Science desktop app reaches the services that an organization or its members connect without going through Anthropic. Jobs, files, and queries go directly from the computer, or from the organization's own compute, to SSH hosts, a Modal account, scientific model endpoints, and cloud storage. The same direct path applies to the external services called by local connectors (both Featured and custom), by sandboxed code, and by remote jobs.